A 400 error on a Claude Messages API request that tries to choose its inference location can come from the model generation. Models released before Claude 4.6 do not support per-request geography selection, and the API rejects the call when the `inference_geo` parameter is present. The request needs either a Claude 4.6 or later model, for example `claude-sonnet-4-6`, or the removal of `inference_geo` when an older model is used.